Windsor.ai for CRM & Pipeline is a plugin listed in the Claude marketplace. It connects three kinds of data to Claude through Windsor.ai: the user's CRM (customer relationship management system), the user's ad accounts, and Google Analytics 4. With those connected, the user can see which campaigns their deals came from.